**Script order for a local validate-plugins run**

A local run of `validate-plugins`, the CI action for Claude plugin marketplace repositories in anthropics/claude-plugins-community, executes seven scripts from `$ACTION_PATH/scripts/` in the order below. `ACTION_PATH` is set to `.github/actions/validate-plugins`, and the other required environment variables are exported first.

```bash
bash $ACTION_PATH/scripts/00-detect-changes.sh
bash $ACTION_PATH/scripts/11-validate-invariants.sh
bash $ACTION_PATH/scripts/20-validate-cli-marketplace.sh
bash $ACTION_PATH/scripts/30-validate-cli-external.sh
bash $ACTION_PATH/scripts/40-validate-cli-local.sh
bash $ACTION_PATH/scripts/41-validate-aux-files.sh
bash $ACTION_PATH/scripts/90-report.sh
```